Guests of a campground-booking assistant ask for unpredictable things, such as firewood delivery or kayak rental, so the agent must often find an uncommon action among hundreds. The developer cites Anthropic's equal accuracy results as proof that hiding those actions is risk-free.

Tool search, where definitions marked `defer_loading` are held back and not loaded up front, fits a catalog this size, but that test does not prove the claim. On Claude Sonnet 5 (August 19, 2026), every run answered 15 to 18 of 20 triage issues correctly with or without tool search. However, the agent's own two tools were always loaded, and every tool call went to one of them. No run called the tool search tool or any catalog tool.

The measurement shows what carrying unused definitions costs. Whether the campground agent finds the kayak tool has to be tested with requests that need a deferred tool.